**Q: So why was Bun written in Zig in the first place, if it ended up being ported to Rust? Curious what Jarred was thinking back then.**

Jarred Sumner, Bun's co-founder, originally chose Zig because it offered C-level performance with radical simplicity. Anthropic's July 16, 2026 article on code migrations with Claude Code calls that combination ideal for a solo founder "writing Bun in 1 year in a cramped Oakland apartment pre-LLM." The simplicity came with known tradeoffs. By 2026 Bun's situation was different: its CLI (command-line interface) was getting over 10 million monthly downloads and was used extensively within Claude Code. Sumner then used Claude Code to migrate Bun from Zig to Rust.